**Answers that say more than the reference can still pass**

One generated answer named Voyage AI as Anthropic's recommended embeddings provider, mentioned its domain-specific and bespoke fine-tuned models, and then gave specifics on model offerings that the reference Correct Answer lacked. It was marked correct, because the core substance matched and the additions contradicted nothing. The same reasoning appeared across several recorded verdicts: supplementary, non-conflicting detail was tolerated. This was the behavior of Claude 3.5 Sonnet serving as the LLM judge, the model that grades answers, in the end-to-end evaluation of Anthropic's Claude Cookbook guide on retrieval augmented generation, published July 2, 2024.